# Memo to finance: what adopting EFS adds to the budget

**Subject:** Cost impact of Enterprise Frontier Safeguards (EFS, beta) on Claude Platform

EFS is Anthropic's Zero Data Retention offering for eligible organizations. It is meant for an organization that wants Claude's most capable models but needs its Sealed Safety Data kept in its own cloud account. Two components always come together: a storage bucket that the organization owns, and review of Safety Cases (the cases flagged by automated safety monitoring) by the organization's own team.

**Charges from Anthropic.** Anthropic bills nothing for EFS itself. API pricing stays the same, and so do rate limits and model behavior.

**Charges from the cloud provider.** The bucket is billed in the ordinary way. The forecast needs lines for the storage itself and for reads, writes, and data egress.

**Staff time.** Because reviewing Safety Cases falls to the organization's people, the plan should name who does that work.

**What the spending does not buy.** The bucket is not a readable archive of conversations. It holds Sealed Safety Data, meaning prompts, responses, and model reasoning encrypted in Anthropic's format, and the organization's team can't read it despite owning the bucket.

The bucket arrangement also does not extend EFS to everything on the platform. EFS covers Messages API requests in a workspace configured for it, whichever model serves them. Data that Claude Platform features store for their own use is outside that coverage, even when the feature runs within a Messages API request. Files API uploads, Batch API results, code execution containers, and Claude Managed Agents sessions are examples.